**`BetaLocalFilesystemMemoryTool`**

`BetaLocalFilesystemMemoryTool` is a ready-made implementation of the Claude API memory tool that keeps Claude's memory files on the local filesystem. It ships in the Python and TypeScript SDKs. In Python, import it from `anthropic.tools`, give it a `base_path`, and pass the instance to the beta tool runner, which handles the tool-use loop:

```python
import anthropic
from anthropic.tools import BetaLocalFilesystemMemoryTool

client = anthropic.Anthropic()
memory = BetaLocalFilesystemMemoryTool(base_path="./memory")

runner = client.beta.messages.tool_runner(
    model="claude-opus-5-6",
    max_tokens=1024,
    messages=[
        {
            "role": "user",
            "content": "Remember that customer Acme Corp prefers email follow-ups.",
        }
    ],
    tools=[memory],
)

final_message = runner.until_done()
print(final_message.content)
```